**Reacting to new log lines without repeated checks**

Yusuf's deployment agent rereads a log file over and over to spot errors, and a colleague wants it to follow a live status feed as well.

The built-in `Monitor` tool in the TypeScript Agent SDK fits both needs. It runs a background source and delivers each event to Claude, so Claude can react without polling. With `command`, it runs a script and emits one event per stdout line. With `ws`, it opens a WebSocket and emits one event per text frame. A call provides exactly one of the two, so the log and the feed are separate watches. The `ws` source requires Claude Code v2.1.195 or later.

```typescript
import type { MonitorInput } from "@anthropic-ai/claude-agent-sdk/sdk-tools";

const log: MonitorInput = {
  description: "Deploy log",
  timeout_ms: 600000,
  command: "tail -f deploy.log",
};
const feed: MonitorInput = {
  description: "Status feed",
  timeout_ms: 600000,
  ws: { url: "wss://status.example.com/feed" },
};
```